The Motherboard connector is set up in two steps. First, the user enters the company's Motherboard workspace name, which is the first part of the Motherboard web address. Then the user signs in with a Motherboard account. That account must be one provided by the user's company; the connector requires it before Claude can read the company's service records.